Lina, a school librarian, wants to close her Claude account. A friend told her that some people can't do this on their own and have to write in, and she wonders how to tell which group she belongs to.

Her account settings will answer that. In some scenarios a Claude user must contact Anthropic's support team to delete the account, and when this applies, it is noted in the user's account settings. Lina can look there, for example at Settings > Account on claude.ai.

If she sees such a note, she contacts support. Otherwise she can use the regular deletion steps on the web, in Claude for iOS or in Claude for Android. Either way deletion is permanent, so she should export any data she wants to keep on web or desktop first.